**Changing or disabling MCP call backgrounding in Claude Code**

Claude Code sends long Model Context Protocol (MCP) tool calls to the background after two minutes, and environment variables adjust this. To shut off both MCP call backgrounding and background commands, set `CLAUDE_CODE_DISABLE_BACKGROUND_TASKS` to `1`. To switch off the MCP behavior, or to choose a different threshold, use `CLAUDE_CODE_MCP_AUTO_BACKGROUND_MS` with `0` or with the desired number of milliseconds. One exception remains when the threshold is reduced: in Code Mode, calls made from code keep their wait of up to ten minutes.